**Streaming tool calls by hand in Python: the shape of the loop**

The Anthropic Python SDK offers a tool runner that can stream. A developer who is not using that runner, and who still needs per-token streaming with tools, writes a manual loop against the Claude API instead. The loop has three parts: tool definitions, a streaming request, and event handling.

Each user-defined tool carries `"eager_input_streaming": True` as a top-level key, next to `name`, `description` and `input_schema`. The flag makes a large input, such as the body of a file, stream out while it is being generated.

```python
tools = [
    {
        "name": "write_file",
        "description": "Write text to a file at the given path",
        "eager_input_streaming": True,
        "input_schema": {
            "type": "object",
            "properties": {
                "path": {"type": "string"},
                "contents": {"type": "string"},
            },
            "required": ["path", "contents"],
        },
    }
]

while True:
    with client.messages.stream(
        model="claude-opus-5-6",
        max_tokens=64000,
        tools=tools,
        messages=messages,
    ) as stream:
        for event in stream:
            if event.type == "text":
                print(event.text, end="", flush=True)
            elif event.type == "input_json":
                print(event.partial_json, end="", flush=True)
        response = stream.get_final_message()
    ...  # check stop_reason, validate, run tools, append turns
```

Two event types matter for display. A `text` event holds a piece of the reply in `event.text`. An `input_json` event holds a fragment of a tool's input in `event.partial_json`, and with eager streaming these fragments show up immediately.

Once the events are exhausted, `stream.get_final_message()` is called while still inside the `with` block. It returns the assembled message, whose `stop_reason` and `content` drive the rest of the iteration. The outer `while True` repeats the request until the loop breaks or raises. This skeleton leaves out the `ValueError` guard around the stream and the input checks that eager streaming requires.